**Q: Fixed the wrapper path in my settings file. Is saving it enough, or is there another step?**

There is one more step: restart Claude Code's background service, the process that hosts background sessions. Once the `CLAUDE_CODE_PROCESS_WRAPPER` value is corrected in the `env` block of your Claude Code settings, run this from a shell:

```sh
claude daemon stop --any
```

With the old service stopped, the next session you dispatch starts a new background service that is wrapped by your launcher. To confirm the result, check `/status`, which shows the resolved launch command in its Self-exec entry and warns when the running background service differs from it.